Silently fabricating a lesson is forbidden when an uploaded science lesson cannot be read or a linked one cannot be fetched. Claude is instead to state the error clearly and ask the teacher to re-share an unreadable file (Scenario B), or to paste the text or upload the file after a failed URL fetch (Scenario B2). When reading succeeds, the next job is confirming grade level, Performance Expectation (PE), anchoring phenomenon, lesson structure and phases, and the foregrounded SEP(s) (science and engineering practices) and CCC(s) (crosscutting concepts). These are instructions from the `k12-lesson-differentiation` skill in the anthropics/k12-teacher-skills repository.